**Q: TypeScript project, self-hosted sandbox for Claude Managed Agents. Is there one call that hands back the whole standard file-and-shell tool set?**

Yes: `betaAgentToolset20260401(ctx)`. Its argument is an `AgentToolContext`, the object that tool calls execute in, which carries the working directory and the path policy. The return value holds the standard implementations of six tools: `bash`, `read`, `write`, `edit`, `glob` and `grep`.

The Python SDK spells the same function `beta_agent_toolset_20260401(env)`, and the Go SDK spells it `agenttoolset.BetaAgentToolset20260401(env)`.

If you run `EnvironmentWorker`, the SDK's end-to-end worker helper, you may never call it directly, because that helper manages the context and defaults to the standard toolset. Managed Agents is in beta (header `managed-agents-2026-04-01`) on the Claude API and Claude Platform on AWS.